`Version` and `UpdatedAt` are fields on every item that `client.Beta.Agents.Versions.ListAutoPaging` yields in the Go SDK (beta namespace) when it lists the versions of a Claude Managed Agents agent. `Version` is the version's number. `UpdatedAt` is a timestamp, and `version.UpdatedAt.Format(time.RFC3339)` renders it as text.

```go
iter := client.Beta.Agents.Versions.ListAutoPaging(ctx, agent.ID, anthropic.BetaAgentVersionListParams{})
for iter.Next() {
    version := iter.Current()
    fmt.Printf("Version %d: %s\n", version.Version, version.UpdatedAt.Format(time.RFC3339))
}
if err := iter.Err(); err != nil {
    panic(err)
}
```